**Shared defaults with a one-off exception in a Python client**

An application can use one set of limits for most of its Claude API traffic and a different one for a particular call. Values given to the constructor of the Anthropic Python SDK apply to every request, and a per-request override covers the exception.

```python
from anthropic import Anthropic

client = Anthropic(timeout=20.0, max_retries=0)

client.with_options(max_retries=5).messages.create(
    max_tokens=1024,
    messages=[{"role": "user", "content": "Hello, Claude"}],
    model="claude-opus-5-6",
)
```

The client here disables retries by default, yet this call may retry five times. The method responsible is `with_options()`, which accepts `timeout` as well.